On the morning of a launch, a release manager at a ticketing company sees a failed test and has to decide what to do. She needs to understand the failure, see how the test differs from an earlier version, and judge whether the release can go ahead.

The mabl plugin in the Claude marketplace, which is the MCP server for the mabl test automation harness, lists tools named for this kind of analysis and comparison:

```
analyze_mabl_failure
analyze_mabl_results
analyze_test_impact
check_release_readiness
compare_mabl_flow_versions
compare_mabl_test_versions
```

Three names begin with `analyze` and cover a failure, results, and test impact. Two begin with `compare`, one for versions of a mabl flow and one for versions of a mabl test. By name, her three questions line up with `analyze_mabl_failure`, `compare_mabl_test_versions`, and `check_release_readiness`.